**Q: Our CI runner has Workload Identity Federation variables plus Claude Platform on AWS settings, and no API key or auth token. What will `ant` pick, and what changes if I name a profile?**

Federation wins over the AWS settings, because the Anthropic CLI (`ant`) checks Workload Identity Federation env vars ahead of all platform settings. A named profile ranks higher still. This stretch of the first-match order is:

1. The profile named by `--profile` or `ANTHROPIC_PROFILE`
2. Workload Identity Federation env vars
3. Claude Models on Google Cloud (Anthropic managed)
4. Claude Platform on AWS
5. Microsoft Foundry (`ant` 2.6.0 or later)
6. Amazon Bedrock (`ant` 2.15.0 or later)

Naming a profile on that runner would therefore displace federation.